The code behind a novel-translation agent includes a home-made routine that digs up yesterday's glossary and progress notes and prepends them to the first message. Its developer would like the agent to look for earlier work by itself.

That happens with the Claude API memory tool, available on all Claude 4 and later models. Once the tool is enabled, a model such as `claude-opus-5-6` automatically checks its memory directory before starting a task. While working, it stores what it learns in files under `/memories`, and in later conversations it reads them back to continue where it stopped. With the Python SDK:

```python
client = anthropic.Anthropic()

message = client.messages.create(
    model="claude-opus-5-6",
    max_tokens=2048,
    messages=[{"role": "user", "content": "Continue translating chapter 9."}],
    tools=[{"type": "memory_20250818", "name": "memory"}],
)
```

The application still needs a handler that runs each requested operation and returns its result.